Claude Opus 5.6, running adaptive thinking at `low` or `medium` effort, occasionally skips steps and miscalculates if the prompt asks for only a number. Adaptive thinking lets Claude determine how much to reason on each request, and effort is its main control. All three conditions belong to the warning: the model, one of those two effort levels, and a number-only request. Prevent the error by having the model work out the calculation.